**Listing only untagged spend, plus a stale value**

*Two things. I want just the Usage and Cost Analytics API rows that have no cost-code value, so I can chase them. And one project that I retagged an hour ago still shows its old code.*

For the first, filter the report for usage with no value. That returns only the rows that lack a tag value.

For the second, wait and run the report again later. After a recent change to a project tag, a report can show the previous value or no value at all. If the change wasn't recent, the project tags guide lists other causes. Both answers concern reports by project and project tag, in beta under the header `analytics-usage-cost-2026-08-24`.